**Briefing for IT and Security Teams: Controls in Tines 3B**

**Subject.** Tines 3B is an enterprise AI platform in which Claude powers the applications, agents and workflows that teams build. Tines contributes the infrastructure and controls that IT and Security staff require to support that software at scale. The points below summarize those controls as the product's Claude Marketplace listing describes them.

**Oversight.** The listing says that IT and Security teams get centralized oversight of four areas:

- credentials
- execution
- usage
- costs

It adds that this oversight does not limit who can build.

**Deployment.** Software on Tines 3B runs with isolated execution and secure credential handling. Proposed changes are held apart from production and stay separate until they have been reviewed and approved.

**Reliability.** When something fails, teams can investigate using execution history. Two named features, Autofix and Autotune, propose repairs and improvements, and those proposals are put forward for review.

**A common thread.** Review appears in both the deployment controls and the reliability features. Autofix and Autotune are described as proposing changes for review, and the platform keeps proposed changes out of production pending review and approval.